Nadia maintains a board-game rules helper and has put off separating her players' Claude API traffic. She assumes she must first add a real-name box to signup and forward names and email addresses to Anthropic.

Neither step is needed. A user profile, the record that lets Anthropic tell one end customer's traffic from the rest, can be created and used without identifying information about that customer. On `POST /v1/user_profiles`, `name` is optional.

For an end customer whose name can't be shared, the developer leaves `name` out and sends `external_user_details.name_hash` instead. Email addresses are always sent in hashed form: a user profile has no field for the address itself, so the value goes in `external_user_details.email_hash`. Nadia computes any hash herself with a function she chooses. She can also skip both hash fields, since they are optional too.